**Q: Most of our calendar MCP server's tools are fine for Claude, but I want a person to sign off before anything gets deleted or shared. Is there a simpler route than allowlisting everything else?**

Use a denylist. In the MCP connector (a beta feature of the Messages API), tools are enabled by default, so you can skip `default_config` and disable only the unwanted tools in the `configs` object of the server's `mcp_toolset`:

```json
{
  "type": "mcp_toolset",
  "mcp_server_name": "google-calendar-mcp",
  "configs": {
    "delete_all_events": { "enabled": false },
    "share_calendar_publicly": { "enabled": false }
  }
}
```

All other tools stay enabled. Denylisting write or destructive tools is the recommended approach in two situations: when you want a human confirmation step before state changes, as you do, and when you are building a read-only assistant.